The clinical-trial-protocol skill in Anthropic's anthropics/healthcare repository lists topics for an intervention-specific toxicity table by therapy type. Immunotherapy covers immune-related pneumonitis, colitis/diarrhea, hepatitis, endocrinopathies (thyroid, pituitary, adrenal) and dermatitis, plus management algorithms with corticosteroid dosing (prednisone 1-2 mg/kg/day), a taper schedule and resumption criteria. Chemotherapy covers peripheral neuropathy, ototoxicity, cardiotoxicity with LVEF (left ventricular ejection fraction) thresholds, and mucositis/stomatitis. Targeted therapy covers rash, diarrhea, hypertension, hand-foot syndrome and target-specific toxicities.